For a bicycle shop's parts catalog, a developer is building an agent with Managed Agents on Claude Models on Google Cloud (Anthropic managed). The agent has to open manufacturers' spec pages, and the developer is about to write a custom page downloader for it.

That downloader is unnecessary. The web fetch tool, which lets Claude retrieve full webpages and PDF documents, is available through Managed Agents on all models on the Claude API, Claude Platform on AWS, and Claude Models on Google Cloud (Anthropic managed). It is part of the agent toolset and is on by default once the toolset is added.

Configuration is narrower than in the Messages API. Domain lists (with no paths) and `max_content_tokens`, which limits how much fetched content consumes tokens, go on the toolset's `web_fetch` entry. `max_uses`, `citations` and `cache_control` are not available in Managed Agents.